**Q: With per-message effort on the Claude API, I figure I can put the system message anywhere and the new effort applies instantly and forever. Fair?**

That is three assumptions, and the feature has a rule for each one. Per-message effort, whose request pairs a system message with a beta header, defines where that system message must go, when an effort change takes effect, and how long the change holds. It also has its own errors and restrictions, and it is supported on specific platforms and models. Read the rules at `https://platform.claude.com/docs/en/build-with-claude/effort-per-message.md` before writing the code that inserts the message, and confirm there that both your platform and your model support the feature.